**We turned on matter workspaces in the corporate-legal plugin and have several deals going. Where does the material contracts schedule get saved, and can the skill look at my other deals' files?**

With matter workspaces enabled, the material-contract-schedule skill in Anthropic's claude-for-legal repository has Claude load the active matter's `matter.md`, which holds matter-specific context and overrides. Outputs are written to that matter's folder:

```
~/.claude/plugins/config/claude-for-legal/corporate-legal/matters/<matter-slug>/
```

As for your other deals, the skill instructs Claude never to read another matter's files unless the `Cross-matter context` setting is `on`. If that setting is not `on`, the instruction keeps Claude out of every other matter's folder while it builds the schedule.